# Questions and answers: names and identifiers in Claude Code telemetry

**What does `OTEL_LOG_TOOL_DETAILS=1` add to Claude Code's OpenTelemetry export?**
It logs tool parameters in tool events and in span attributes. That includes Bash commands, tool input, skill names, the names of workflows that users wrote, and MCP (Model Context Protocol) server and tool names. The variable is disabled by default.

**With it off, are MCP names gone from the data?**
Not entirely. Certain span attributes, `tool_name` among them, carry MCP server and tool names regardless of the value. Sessions that Claude Desktop owns are a second exception: their `tool_decision` and `tool_result` events still report `mcp_server_name` and `mcp_tool_name` for Claude Desktop's in-process servers.

**Why do third-party plugin names show up when the variable was never set?**
While `OTEL_LOG_TOOL_DETAILS` is unset, third-party plugin and skill names can appear in the `plugin.name` and `skill.name` attributes. An explicit zero hides them:

```bash
export OTEL_LOG_TOOL_DETAILS=0
```

**If `OTEL_LOG_RAW_API_BODIES` is on, do the tool variables add anything?**
They can. Raw bodies are the full Messages API request and response JSON, and enabling them implies consent to what the prompt and tool variables would reveal. In Code Mode, though, a backend can receive output through `OTEL_LOG_TOOL_DETAILS` and `OTEL_LOG_TOOL_CONTENT` that is missing from those bodies.

**How can I tell which machine ran a session?**
Set `OTEL_RESOURCE_INCLUDE_HOST=1` on Claude Code v2.1.326 or later. Metrics, events and traces then have the machine's name and ID among their resource attributes. The option stays disabled until you set it.